Users do not have to know where the underlying data lives, and AI agents still reason, answer and act with the right business meaning: that is the outcome one Claude marketplace listing claims for its plugin. The listing attributes it to a Context Graph, which links an organization's metrics, entities, business rules, terminology and source systems. The plugin behind that graph is Jedify.